**Is the feedback sample representative?**

Some voices are louder than others in customer feedback. Survey promoters write comments and detractors only choose a score, account managers relay the complaints of enterprise customers, and power users may simply submit more. An analysis in the Claude app describes the data it was given, so deciding whether that data represents the real user base remains the user's job. One check is to ask Claude: "What's the breakdown of feedback by user segment? Are we over-indexed on hearing from any particular group?" The skews that this question helps expose are called echo chamber effects.